Tenants in an apartment block received a rent-change notice while the landlord was still reading the request to approve it. The property-management agent had called a home-made "check with the owner" tool, and the developer assumed everything would pause until the owner replied.

In a Claude Managed Agents session created with `async_tools={"type": "enabled"}`, an approval holds one call, not the agent. Other work goes on while the call waits, and a custom tool that asks a person doesn't stop that work.

The gate belongs on the action itself. Put `always_ask` on the tool that sends the notice, or check the owner's approval inside your own code that sends it. The agent can also reach the same goal another way before the owner answers. If all work must stop while a person decides, create the session without async tools.